After three years immersed in research on soil carbon, an ecology postdoc struggles to answer a colleague who asks what the dominant school keeps overlooking. She has absorbed its assumptions so thoroughly that the gaps no longer stand out.

Claude's inline literature map addresses this directly. Claude groups the papers she attaches into clusters by claim, and each cluster has a panel with a blind-spot section. That section is Claude's reading of what the camp consistently undertheorizes, the sort of gap a reader stops seeing once inside a literature.

She attaches her papers or notes, asks Claude to map the agreements and disagreements, and adds: "If I click into a group, give me the short version of what they've got and what they're missing." Because the blind spots are Claude's reading, she weighs each one against her own knowledge of the field.